One proof of `example.com` serves an app whose homepage is `https://www.example.com`, and it also takes in `id.example.com` or any other subdomain. The reason is the definition that the Claude Console uses for Sign in with Claude apps (beta): a domain is a hostname minus a leading `www.`, and the homepage's domain is the app's domain. Once it's a proven domain, it remains one.